Marcus teaches fitness classes over Zoom and has hired a developer, Aiko, to analyze his on-camera movement picture by picture. Aiko needs to receive each image in her code and know its layout and size.

The meeting-bots guide in the partner-built Zoom plugin for Claude handles video with a renderer delegate. Aiko subclasses `IZoomSDKRendererDelegate` from the Zoom Meeting SDK and overrides `onRawDataFrameReceived(YUVRawDataI420 *data)`, which receives the frames. They arrive in I420, a YUV 4:2:0 planar format, with separate Y, U and V planes. The frame's dimensions are read from the data object itself through `GetStreamWidth()` and `GetStreamHeight()`.

```cpp
class VideoRawDataDelegate : public IZoomSDKRendererDelegate {
public:
    void onRawDataFrameReceived(YUVRawDataI420 *data) override {
        int width = data->GetStreamWidth();
        int height = data->GetStreamHeight();
        // save or process the frame
    }
};
```

With width and height in hand, she can save the frame or process it in real time.